If `/config` in Claude Code shows no row for turning workflows on or off, look at settings outside your user file, such as project, local, or managed settings. The row is hidden whenever one of those defines `enableWorkflows` or has `disableWorkflows` set to `true`. When visible, it is labeled **Dynamic workflows**. It stores your choice as `enableWorkflows` in user settings and deletes that key once your choice matches the plan's default again.